**Structured output parsing in the Anthropic SDK for Rust 0.2.0**

Structured output parsing got a performance change in version 0.2.0 of the Anthropic SDK for Rust (2026-12-16): an output began to be parsed only once if its type has no limits. One side effect concerns a signed field whose schema is unsigned, such as an `i32` carrying this attribute:

```rust
#[schemars(with = "u32")]
```

If the type has no other limits, that field now accepts a negative number.